**Why a wait for outputs can last forever**

When an agent's turn changes no output files, a self-hosted Claude Managed Agents server has no completion signal to send, and an unbounded wait never ends. Cap the wait, for example at 5 minutes. For turns that do change outputs, the signal that copying has finished is the `session.files_synced` event. It's a preview event that may change, and your requests need the `self-hosted-files-2026-12-09` beta in the `anthropic-beta` header to use it.